Claude Cowork can read a financial model from a folder attached to the session and check it against a company's earnings release and call transcript. It reports two things: where the user's forecast was off, and which of the model's assumptions the transcript doesn't support. For example, it might flag an FY28E gross margin of 43.0% because management gave no FY28 guidance on the call. The release and transcript come through the S&P Global connector.